**Q: I'm new to handling refusals on the Claude API. In what situations is fallback credit worth using?**

Fallback credit is a beta Messages API feature (`fallback-credit-2026-07-01`): a refusal returns a token, and sending it on a retry to another model lowers that retry's cost. Reach for it in these situations:

- Your own code implements the retry that follows a refusal.
- You cache long conversations or long system prompts. The credited portion is then billed at the cache read price on the fallback model.
- You would like the second model to pick up an unfinished answer where it stopped instead of beginning again.

Suppose your chat app caches a large system prompt and has a handwritten retry path. That app matches the first two points. Without custom logic, server-side fallback or client-side fallback handles the credit for you.